A Claude subscriber whose usage allowance comes back every five hours is seeing the session limit, which most paid Claude plans pair with a weekly limit. The paid option without that five-hour limit is a verified Ultra account, though Ultra still carries a weekly limit. Subscribers on Max or Ultra who use Fable have one more allowance to watch, the Fable weekly limit, which is separate from the plan's regular weekly limit.